**Q: I gave Claude a `get_quote` tool definition through the API. So Claude computes the premium itself now, right?**

No. With client-side tool use in the Claude API, the definition that you pass in `tools` performs no calculation or action. It only gives Claude a way to signal to your application that a tool should be used, along with the arguments that Claude specifies. Your own code does the work.

In Anthropic's Python insurance chatbot example, the definition named `get_quote` is paired with an ordinary function in the application:

```python
import time

def get_quote(make, model, year, mileage, driver_age):
    """Returns the premium per month in USD"""
    time.sleep(1)
    return 100
```

When Claude's response ends in a `tool_use` block, the application calls this function with the block's arguments and sends the result back to Claude. The premium comes from the function.